**I'm new to SPIRE. I never set a token lifetime, so how long does the token my service uses for the Claude API last?**

Five minutes. That is SPIRE's built-in default lifetime for a JWT-SVID, the signed JSON Web Token that proves your workload's identity when it authenticates to the Claude API through Workload Identity Federation.

A lifetime that short means the token has to be rotated continuously while the service runs. One way to do this is spiffe-helper, a sidecar utility that fetches a JWT-SVID from the SPIRE Agent, writes it to a file, and fetches a replacement before the old one expires. If you change the lifetime with `default_jwt_svid_ttl`, stay within the federation issuer's configured maximum, 1 hour by default.